A metric that someone checks every Monday in a business intelligence (BI) tool can become input for Claude's work. The same goes for figures in a Tableau view or a Looker dashboard. Claude can open the internal dashboard in the browser, pull the numbers, and download them to the person's computer, then draw on them in Claude Cowork tasks. Claude in Chrome is what makes this possible, working in a session the user has already signed in to when the dashboard needs a login.